Raising the retry count from two to three is a one-property change in the Anthropic C# SDK. Two is what a client uses for retryable Claude API errors when nothing is configured. For a client-wide change, construct it as `AnthropicClient client = new() { MaxRetries = 3 };`. For one message request only, write `client.WithOptions(options => options with { MaxRetries = 3 }).Messages.Create(parameters)`, passing the request's `MessageCreateParams`. The property in both forms is `MaxRetries`.